A reconnect or a change of device counts as a first-class state transition in a macOS app built on Zoom's Video SDK, so the app's state handling should cover both. The same app should index each participant's state by user/session IDs and reconcile the moments when it subscribes to or unsubscribes from video, audio and share streams. The Zoom plugin for Claude, in Anthropic's knowledge-work-plugins repository, groups this guidance under Confirm Event/State Handling in its Video SDK macOS runbook.